Whether to give up on redeploying an old self-hosted Claude Managed Agents release and restore a database backup is decided by one phrase in the logs. Docker Compose operators check `docker compose logs` when starting the old stack fails. Kubernetes operators read the migration log and, on finding the phrase, let Helm fail first. In both cases the text that ends the redeploy is `cannot downgrade`.